# Design note: what a bootstrap response must contain for Claude Desktop on 3P

**Context.** Claude Desktop on third-party (3P) accepts the keys from its configuration reference in every kind of deployment. The place where keys are set, the way they are delivered and the value format vary between device configuration and the Enterprise Admin Console. Device configuration has three possible homes: an MDM (mobile device management) profile or registry policy, the local configuration file, or a bootstrap server that the device points to. The app reads the configuration at launch or fetches it from that server. With a bootstrap server, the MDM profile carries the bootstrap keys instead of the full configuration.

**Rule 1: the response is the configuration.** When a bootstrap response is available, the app treats it as the effective configuration. Suppose the server is able to set a key and the response leaves it out. The app then treats the key as unset and doesn't inherit the profile's value. The response therefore has to include every server-settable key that you want in effect.

**Rule 2: MDM only keys don't work in a response.** The configuration reference labels some keys **MDM only**, and the app ignores them when they arrive from the server. Set them in the profile or in the local file.

**Rule 3: a limited profile still owns certain keys.** A profile may set nothing but the category called app-behavior keys. In that case the app takes some keys from the profile alone, and it ignores whatever the response says for them.

**Resulting layout.**

| Location | Contents |
| - | - |
| MDM profile | Bootstrap keys |
| MDM profile or local file | Keys labeled **MDM only** |
| Bootstrap response | Every server-settable key you need, as JSON |